A conference organizer's developer, Mateo, has set up one agent that hands work to several others for venues, speakers and travel. Looking at a live session, he wants to see which helpers the lead agent may bring in and how each is defined.

In the beta Claude Managed Agents API for Amazon Bedrock, a session returns its resolved multiagent orchestration configuration as `BetaManagedAgentsBedrockSessionMultiagent`, which is a `BetaManagedAgentsBedrockSessionMultiagentCoordinator` object:

```
type: "coordinator"
agents: array of BetaManagedAgentsBedrockSessionRosterEntry
```

This object is the resolved coordinator topology, with full agent definitions for each roster member. The `agents` array holds the full `agent` definitions that the coordinator may spawn as session threads. Mateo reads that array to confirm his three helpers are on the roster.